A sales operations analyst at a hardware reseller spends half an hour pulling prices from several systems for a simple order and worries about typos reaching the buyer. World Wide Technology (WWT) faced the same situation before it adopted Claude, according to Anthropic's case study. Sales operations owns WWT's quoting process, and even a routine quote took an advisor 20 to 30 minutes to assemble from supplier platforms and WWT's own systems. Each manual step was another chance for an error to reach the customer. The work was heavy because each project has a design unique to its customer. Greg Schloemann, VP in WWT's AI Transformation Office, described selling hardware and software solutions to the largest accounts as "very complex and very customized when you're dealing with Fortune 100 customers."